"Where did those four minutes go?" asks the product lead of a brochure-writing service. The developer has been guessing from the gaps between the agent's messages.

Span events in Claude Managed Agents (beta, header `managed-agents-2026-04-01`) are observability markers that wrap activity so that timing and usage can be tracked. There are five:

- `span.model_request_start`: a model inference call has started.
- `span.model_request_end`: that call has completed, with token counts in `model_usage`.
- `span.outcome_evaluation_start`: outcome evaluation has started.
- `span.outcome_evaluation_ongoing`: a heartbeat while the evaluation continues.
- `span.outcome_evaluation_end`: an evaluation cycle has completed.

An outcome is a target defined with `user.define_outcome` for the agent to work toward. By noting when the start and end markers occur, the developer can separate time spent in model calls from time spent evaluating the brochure.